**Q: I've set `model` in three different Claude Code settings files. Which one wins, and does the winner wipe out my allow rules from the others?**

In settings precedence, managed settings and the `--settings` flag rank above `.claude/settings.local.json`, which ranks above `.claude/settings.json`, which ranks above `~/.claude/settings.json`. For most single-value keys, such as `model`, Claude Code uses the highest-ranked value. With `model` set in all three files, and no managed setting or `--settings` flag supplying it, the value in `.claude/settings.local.json` is used. Lists behave differently: most of them, such as `permissions.allow`, merge across files, so the allow rules from your lower-ranked files are combined with the others and not replaced.